**When Skill and plugin security scanning is locked off**

**Skill and plugin security scanning** can be locked off for a Claude Enterprise organization for a reason other than HIPAA, such as zero data retention or customer-managed encryption keys. In that case, skills don't migrate from Claude Desktop on a cloud provider, although plugins and plugin marketplaces do. Users won't find the skills offered in **Settings > Privacy > Import** either. Admins should tell them to upload their skills in **Customize > Skills** instead.